A data manager building forms for a trial in older adults expects many participants to be taking other medicines, vitamins or acupuncture alongside the study drug. He needs the protocol to tell him what to record and at which visits.

Section 6.5, "Concomitant Therapy," of the NIH-FDA clinical trial protocol template is where he looks. The template is an asset of the clinical-trial-protocol skill in Anthropic's anthropics/healthcare repository. Authors fill in 6.5 if it applies and otherwise note it as not applicable. Its content should be consistent with the medication restrictions already listed in the inclusion/exclusion criteria. It describes the data to be recorded on permitted concomitant (accompanying) medications, supplements, complementary and alternative therapies, treatments and/or procedures, and it says when that information is collected, for example at screening or at all study visits.